**Server-side classifier review on a direct Anthropic API connection: versions**

Server-side classifier review lets Claude Code's auto mode have the server check actions within the session's model requests. On a direct connection to the Anthropic API, sessions ask for it as Anthropic rolls it out, with these minimum Claude Code versions:

- Interactive terminal, Pro, Max, Ultra, or Team plan: v2.1.271
- Interactive terminal, Enterprise plan or Claude API account: v2.1.278
- `-p` and VS Code extension sessions: v2.1.278
- Agent SDK and desktop app sessions: v2.1.281